**Is proofreading my SKILL.md enough before I share it?** *It reads clearly to me, and different teams will run it on different Claude models.*

Reading it over doesn't replace testing. A good Agent Skill is tested with real usage, and it should be tried on all the models you plan to use it with. Skills act as additions to a model, so how effective one is depends on the model underneath it.

Because your teams use several models, aim for instructions that work well with all of them rather than tuning the text to a single one. For instance, wording that works perfectly for Claude Opus might need more detail for Claude Haiku. List the models your teams will use and run realistic tasks on each.